A real-estate startup runs a listing writer and a lead-scoring job as separate projects. The listing service should touch only its own resources, while one shared backend has to work in either project without juggling several credentials.

Developer API keys on Claude Platform cover both needs through their scope. Each key is scoped to one workspace or to the organization, where a workspace is a unit that separates API usage by project, environment, or team.

For the listing service, a key scoped to a workspace fits, because it can only access resources within that workspace. For the shared backend, a key scoped to the organization fits. With that kind of key, the backend sends a workspace ID header on each Claude API request to choose the workspace. The value identifies the target workspace, and workspace IDs start with `wrkspc_`, so the backend keeps one ID for each project.